Two knobs control a crossword-clue generator on Claude Sonnet 4.6: a fixed allowance of tokens for reasoning and a raised randomness setting for wordplay. After the model ID changes to `claude-sonnet-5-6`, the requests fail.

Claude Sonnet 5.6 returns errors for both thinking budgets and sampling parameters. The developer deletes `temperature` and any other sampling parameter from the Messages API request, then replaces the budget with an effort level, as in this fragment:

```json
{
  "model": "claude-sonnet-5-6",
  "output_config": { "effort": "medium" }
}
```

There are five effort levels and `medium` is the default. The developer compares several on real clues and tries `max` last, because it can use many more tokens without a better result. Both replacements are required for code moving from Claude Sonnet 4.6, Sonnet 4.5, Sonnet 4 or Claude Haiku 4.5.